**Q:** I expected a validation error if my fallback model can't do fast mode. Never saw one, so it must support it, yes?

**A:** The missing error proves nothing. In server-side fallback, the beta Claude Messages API feature that retries a refused request on another model, a fallback model that lacks a setting from your request uses its own default and returns no error. This covers three settings: the effort level, the thinking type, and fast mode.

A fallback answer may therefore have been produced under different settings than you asked for. To spot those responses, check `usage.iterations` for a `fallback_message` entry, which names the model that ran. If particular settings matter to you, name models you have tested in `fallbacks` (up to three, each among the requested model's permitted fallback models).